The beta header `output-300k-2026-03-24` enables extended batch output, raising the `max_tokens` cap on batch requests to 300,000. It has that effect on Claude Opus 5.5, Claude Opus 5, Claude Opus 4.8, Claude Opus 4.7, Claude Opus 4.6, Claude Sonnet 5.5 and Claude Sonnet 5. Claude Opus 5.6 doesn't offer extended batch output, and its batch cap stays at 128,000 even with the header. Workloads that need longer single-turn output belong on the model they already use.